Three people run an online stationery business, none of them a data specialist, and hiring one is out of reach. They suspect useful patterns sit unnoticed in their sales and marketing numbers. Anthony DelPizzo, Director of Product Marketing at Triple Whale, addressed teams like theirs in Anthropic's case study on Triple Whale's Claude-powered agents. In his words: "Our AI agents automatically identify trends and opportunities in the data that brands couldn't find manually. This gives even small teams with limited resources the ability to make data-backed decisions that previously required teams of dedicated analytics specialists." The claim is DelPizzo's, and the case study frames it around insights that stay hidden because of resource constraints, which is the stationery team's situation.